The Haiku coding block exchanges lookup accuracy for coding quality. It is Anthropic's alternative system prompt for a Claude Haiku 4.5 executor using the Claude API's beta advisor tool, through which the executor consults a stronger advisor model. Close variants of the block were compared with the tool's built-in default on two internal benchmarks. Coding pass rates rose by roughly 7.5 percentage points. Browse-comprehension accuracy dropped by roughly 4 percentage points (n = 1,266). Workloads that mix coding with substantial lookup should keep the standard suggested blocks or gate the swap.